**`search_result` content blocks in the Claude API**

A `search_result` block is a type of content block in the Claude API that carries text the developer has retrieved on their own, such as a passage from a documentation site. The application does the retrieval and hands the passage to Claude in this block. This is the mechanism for retrieval-augmented generation (RAG) with citations: Claude works from the supplied passages, and cited text is returned with the response. In the Anthropic Go SDK, the request type for the block is `anthropic.SearchResultBlockParam`.